Priya leads a small equity research team, and each week her analysts rebuild the same layouts before any analysis starts: the comps table, the valuation model, the quarterly update. Claude for Financial Services Skills address that lost time. They are six specialized Skills that give Claude targeted capabilities for common financial analysis, research, and document creation tasks:

- comps analysis with public/private peers
- Discounted Cash Flow (DCF) modeling
- initiating coverage research
- strip profile/business overview creation
- due diligence data pack creation
- earnings analysis

Each Skill carries the structure that a team already expects from its deliverable, so the analysts' effort goes to judgment calls. Priya should decide what a good output looks like, in format and content, before starting. The Skills are in research preview, available only to Claude for Financial Services users who sign up on the waitlist and are granted access.